**Q: Is there a template showing what an internal-comms newsletter looks like?**

There is. The company newsletter guide in the internal-comms skill of Anthropic's anthropics/skills repository ends with an example format of four sections, each with an emoji code in its heading. Shortened, it looks like this:

```
:megaphone: Company Announcements
- Announcement 1

:dart: Progress on Priorities
- Area 1
    - Sub-area 1

:pillar: Leadership Updates
- Post 1

:thread: Social Updates
- Update 1
```

The full example shows three announcements, three posts and three updates. Progress on Priorities is the one section with nested bullets: it lists three areas, each with three sub-areas beneath it.